**Q: If I ask the eval-audit-and-sweep skill to both check my eval and pick a model, I'd guess it checks the eval before comparing models. Do I have that order right?**

You do. The eval-audit-and-sweep skill in anthropics/cwc-workshops tells Claude to run Phase 1, the audit of the eval's reliability, first whenever a user asks for both phases. The same rule applies when the request is ambiguous and Claude cannot tell which phase is wanted. The skill gives its reason directly: "a sweep over a broken eval produces misleading numbers." Phase 2, the sweep across models and inference parameters, can still be run alone if that is all you ask for, since the two phases are independent.